**We track work in Linear and keep customer records in a CRM. What can Circleback's automations actually do with what comes up in a call?**

Anthropic's case study on Circleback, the Claude-based meeting intelligence platform, lists four things its custom automations do. They identify feature requests, create Linear tasks, update CRMs, and route product feedback to the right teams. Both of the systems you mention are on that list: Linear receives tasks, and CRM records get updated. The Circleback team said Claude's instruction following gave them the precision they needed for automated workflows, and at the time of the case study they were running Claude Haiku 3.5 and Claude Sonnet 4.